**Q: My Python MCP server is its own `uv` project in a separate folder. What command should my client use to launch it so that it gets its own packages?**

Give the client a server command of the form `uv --directory <folder> run <file>`. Launched that way, a Model Context Protocol (MCP) server that is a `uv` project runs with its own dependencies. With the Python client from the MCP tutorial and a server file `weather.py` in a `weather` folder, the full line is:

```bash
uv run client.py uv --directory ./weather run weather.py
```

The first `uv run` starts the client, and everything after `client.py` is the server command. If the relative path doesn't work, use an absolute one such as `/Users/username/projects/weather`.